**Listing Managed Agents on the Claude API**

The Managed Agents beta of the Claude API has a List Agents endpoint for seeing which agents exist. It is a read operation, `GET /v1/agents`, and it returns its results one page at a time.

A minimal request on the Claude API authenticates with an API key sent as a bearer token:

```bash
curl https://api.anthropic.com/v1/agents \
    -H 'anthropic-version: 2026-10-21' \
    -H 'anthropic-beta: managed-agents-2026-04-01' \
    -H "Authorization: Bearer $ANTHROPIC_API_KEY"
```

Three headers are defined as optional for this endpoint: `anthropic-version`, `anthropic-beta` and `anthropic-workspace-id`. Anthropic's example requests nevertheless send the first two, with the version `2026-10-21` and the beta value `managed-agents-2026-04-01`, as the command above does.

The response body has two top-level members. The first, `data`, is an array of `BetaManagedAgentsAgent` objects, one for each agent on the page. The second, `next_page`, is an opaque cursor, meaning a string that a client hands back unchanged to fetch the following page. It is null once no results remain.

In the example response for this endpoint, an agent object carries `"type": "agent"` and an `id` that begins with `agent_`, such as `agent_011CZkYpogX7uDKUyvBTophP`. Its remaining fields fall into three groups:

- **Description:** `name`, `description` and `metadata`.
- **Configuration:** `system`, `model`, `tools`, `skills`, `mcp_servers`, `multiagent` and `execution_identity`.
- **History:** `version`, `created_at`, `updated_at` and `archived_at`.

The sample agent is named "My First Agent", is at `version` 1, and has null values for `archived_at` and `multiagent`.